**Q: Short on time with a small-business plugin page. Can dark mode and the copy button's backup path be dropped?**

Keep both. The `artifact-style.md` file in Anthropic's small-business plugin tells skills not to skip dark mode, since much of the style guide exists to prevent an unreadable page in the other theme.

It also says not to assume the clipboard API works, because the sandbox can block it. Test it and ship the fallback. In the sample copy block, the button calls this function when clipboard writing is unavailable or fails, and the function selects the text for manual copying:

```js
function fallbackSelect(btn) {
  const range = document.createRange();
  range.selectNodeContents(btn.nextElementSibling);
  const sel = window.getSelection();
  sel.removeAllRanges();
  sel.addRange(range);
  btn.textContent = 'Selected — press Cmd/Ctrl+C';
}
```